**Q: I travel a lot and work from different countries. Am I right that Vertiso Memory isn't limited to one region?**

You're right, with two exceptions. The Vertiso Memory listing in the Claude marketplace says it is "Available worldwide except where prohibited by applicable law or unsupported by our service providers." The first exception is legal: Vertiso Memory is not offered in places where applicable law prohibits it. The second depends on the maker's service providers: places they do not support are excluded as well. Outside those two conditions, the maker describes this memory layer for AI agents as available everywhere.